Comparing a Claude Managed Agents response with the request that produced it can reveal a field you never sent. An override for the `grep` tool written with only `name` and `enabled` comes back carrying an extra key whose value is also `grep`. Nothing is wrong: the server inferred it, and it appears on every `configs` entry of `agent_toolset_20260401` in responses. You can supply it in requests, matching `name`, or skip it. That key is the entry's `type`.